**How current is a Security posture result?**

The Claude Compliance API offers an endpoint, `GET /v1/compliance/organizations/{organization_id}/security_posture`, that reports on most of an organization's security controls. It does not hand back a report prepared earlier. Every control is evaluated when the call arrives, and the response field `evaluated_at` holds the time of that evaluation, for example `"2027-02-09T09:00:02.417305Z"`.

Evaluation at request time does not guarantee that the latest edit is visible. A change from the last few minutes might not show. An administrator who turns on single sign-on and queries the endpoint right away can still see the earlier value for the `sso_enabled` control, even though `evaluated_at` is later than the edit. The timestamp says when the controls were evaluated, and it makes no promise that every earlier change was picked up.

Results can also move when nobody has edited anything. Two examples are an end date arriving and Anthropic changing a recommended value. Two responses taken a week apart can therefore differ for an organization whose settings stayed the same all week.

The call itself stores no result. A team that wants to compare this week's posture with last week's has to save each response on its own side, and `evaluated_at` is the natural label for each saved copy because it identifies the moment that the copy describes.